**Budget errors in the growth-pulse skill**

The growth-pulse skill belongs to Anthropic's small-business plugin, published in the GitHub repository anthropics/knowledge-work-plugins. One of its reference files, `gotchas.md`, catalogues failure modes that produce confidently wrong growth advice. The file gives a financial reason for existing: owners move real budget on the strength of the pulse, the growth report the skill produces, so a mistake that merely sounds plausible costs money.

The costliest of these mistakes concerns saturation. Cost per lead is the amount spent on a channel divided by the leads it brought in. When spend and cost per lead climb together, the file says, the channel is running out of audience. It is not scaling. The file calls "It's working, spend more" the single most expensive wrong call the skill can make. In its illustration, paid social leads rose from 29 to 47, but spend went from USD 900 to USD 3,200 and cost per lead went from USD 31 to USD 68. Volume grew because spend grew, while efficiency collapsed.

The safeguard is a standing instruction to Claude: compare cost per lead with spend before recommending a budget change, whether up or down. For the saturating channel above, the file's good answer holds budget flat and fixes creative before adding more.

A second budget error comes from invented attribution, meaning revenue credited to a campaign on a guess. The bad example reads "Paid social return: 3.4x", a figure derived by assuming that every new customer that month came from paid social. When a campaign's revenue can't be traced, such a number looks authoritative and is fiction, and budgets move on it, so Claude is told not to produce it.